Aisha's data-processing tool crashes under Claude Code's Bash sandbox because it writes to a cache folder and downloads files from one server. Her first idea is to list it in `sandbox.excludedCommands`, which would run it with no sandbox limits.

A better first step is to grant only what the tool needs, since that leaves the command sandboxed. In `~/.claude/settings.json`, `sandbox.filesystem.allowWrite` adds writable folders and `sandbox.network.allowedDomains` adds hosts:

```json
{
  "sandbox": {
    "filesystem": {
      "allowWrite": ["~/.cache/my-tool"]
    },
    "network": {
      "allowedDomains": ["example.com"]
    }
  }
}
```

On Linux and WSL2 she must create the folder before adding it. The folder should stay off her `$PATH` and away from shell startup files such as `~/.bashrc`, and she should avoid broad hosts, because a command can send anything it reads to an allowed host. Exclusion is the fallback if the tool still fails.